The head of a small accounting office maintains two sets of instructions for Claude. One supplies a technique Claude lacked, and the other records the office's review steps. He asks whether both need checking for the same reason. Anthropic says these two kinds of Agent Skills may need testing for different reasons. The first is a capability uplift skill, which may become less necessary as models improve; evals, tests that check Claude does what is expected for a prompt, show when that has happened. The second is an encoded preference skill, which is more durable but only as valuable as its fidelity to the actual workflow; evals verify that fidelity. In Anthropic's words, either way "testing turns a skill that seems to work into one you know works."